An infrastructure engineer named Yusuf wants to clean up a Slack thread's record while Claude is still partway through a refactor started there. His company runs Claude's sessions on its own machines, and he assumes the cleanup will also free the disk space.

Deleting a Claude Tag session (the record of Claude's work in Slack) through the Compliance API stops the work Claude is doing in that session, and output that isn't saved yet is lost. On self-hosted runners, the organization's own machines, work that the session hasn't pushed can be lost, so Yusuf should get the refactor pushed first if he wants to keep it. The disk space is his job: files that the session left on the runners stay, and his organization deletes them itself. The delete endpoint is in beta and needs the Enterprise plan with the Compliance API enabled.